MAD-based filtering sets quality cutoffs for single-cell RNA-seq data from the Median Absolute Deviation of the dataset itself. The scverse guidelines in the single-cell-rna-qc skill of Anthropic's bio-research plugin favor it because MAD is robust to outliers and adapts to the data. They say fixed thresholds, such as "remove cells with <500 genes", fail for four reasons: protocols yield different ranges, tissues have different characteristics, species have different gene counts, and fixed values are arbitrary and not data-driven.